**Linked billing beta header: which one, and does it go on every call?**

**Answer:** The header value is `user-profiles-billing-2026-10-01`, and it doesn't go on every call. Linked billing, the feature that bills Claude API requests to a customer's own Claude organization, is in beta on the Claude API. The beta header is required only on requests that send `billing_policy`. If a request in your integration includes `billing_policy`, add `user-profiles-billing-2026-10-01` to it. A request that leaves `billing_policy` out doesn't need that beta header.